**The Managed Agents session object**

The session object represents a running agent instance inside an environment in Claude Managed Agents. Its key fields are:

- `type`: always `"session"`
- `id`, `title`: unique ID and human-readable title
- `status`: `idle`, `running`, `rescheduling` or `terminated`
- `created_at`, `updated_at`, `archived_at`: ISO 8601 timestamps, the last one nullable
- `environment_id`: the environment's ID
- `agent`: agent configuration
- `resources`: attached files, repos and memory stores
- `metadata`: user-provided key-value pairs
- `usage`: cumulative usage
- `budget`: spend cap, when one was set at creation
- `stats`: timing statistics